# Design note: what an empty tool description cost in a Claude tool evaluation

**Context.** In the Claude Cookbook recipe "Tool evaluation" (September 2025), agents solve tasks with a tool and then critique it inside `<feedback>` tags. The recipe is written in Python with the Anthropic SDK and sets the model to `claude-sonnet-4-6`. Its system prompt asks for comments on tool names, input parameters, descriptions and errors.

**The tool under test.** The example is named `calculator`. It has one parameter, `expression`, and its schema carries no tool description.

**What held up.** Agents in the sample report called the name clear and descriptive. They also found the `expression` parameter clear or intuitive as a concept.

**What did not.** Knowing that a tool takes an expression does not tell the caller which expressions are legal. The agents noted that the parameter came with nothing about syntax requirements or limitations. The absent description was raised repeatedly across tasks. The mortgage agent wrote that it "makes it difficult to understand what types of expressions are supported," and the quadratic agent blamed it for its initial errors.

**Recommendations from the feedback.**

1. Write a clear description that states the supported syntax, the libraries or functions available, and the tool's limitations.
2. Include examples of supported operations, so that the model does not have to discover the rules by trial and error.
3. Return error messages that say why an operation failed and propose an alternative.

The third recommendation came from the mortgage task. The quadratic agent rated the existing messages as helpful for identifying its syntax issues, so opinion on the messages varied between runs. Both agents asked for documentation of supported operations and syntax.